Specific, bounded tasks that benefit from a fast reply suit a less capable Claude model, which responds sooner and performs best within clear limits. Ambiguous requests call for the opposite choice, as do long jobs in which a single early mistake carries through every later step. For those, a more capable Claude model has the better chance of a correct result and frequently needs fewer turns. In Claude's lineup, Sonnet is less capable than the larger Opus and Fable models.